An IT lead at a regional hospital network keeps a running list of what changed in each tool his staff uses, and he marks which features are finished and which are still being tested. He needed that list for the release in which Claude Dashboards became generally available as Claude Data.

Anthropic's Claude changelog names six additions in that release: data stories, certified queries, live sharing, design systems, caching, and tracked changes. Two of them, certified queries and live sharing, were released in beta. His entry therefore lists all six and flags those two. Certified queries let a data team mark the queries everyone should use, and live sharing shows colleagues current numbers when they open a shared dashboard.